**Our endpoint was down for an hour. How do we find stuck sessions?**

*We had an outage on the server that receives Claude Managed Agents webhooks, and now I don't trust that we saw everything. What backstop should we have had?*

A scheduled sweep. You can miss a webhook delivery, so monitoring for Claude Managed Agents (beta) should also list your sessions on a schedule and check the idle ones. For each idle session, the latest `session.status_idle` event shows why it stopped.

If you use async tools, widen the sweep. In those sessions a tool call can wait for your answer while the status stays `running`, so check `running` sessions as well for calls that are waiting on you.